**A former teammate shared a Claude project with just me and one other person. He's been removed from our Team plan now, and I expected it to be gone. Is it?**

You still have a way to reach it. When a member of a Claude Team or Enterprise organization shared a project with specific users only, that project appears under the "Shared with me" tab after the member is removed from the organization.

It appears there for the specific users it was shared with, which in your case means you and the other person he invited. The "Team" tab is where projects shared with the entire organization end up, so "Shared with me" is the one to check.